Some omissions go unreported because the person affected never knew to expect the item. An advisor asked to supply a manual recap of the last meeting, but never asked whether the estate brief should be converted to .docx or .pdf, would not notice that the format question was skipped. That invisible miss is the example given alongside the instruction "Ask all three" for the closing message in the estate-and-tax-brief skill of Anthropic's Claude for Financial Advisors plugin.